Apple's Foundation Models framework can work with a language model that runs on a server, and Claude can be that model. The connection is made by a Swift package that an app on Apple platforms adds as a dependency. Its name is Claude for Foundation Models, it is in beta, and its code lives on GitHub at `https://github.com/anthropics/ClaudeForFoundationModels`.